Before undoing an upgrade, a car-rental company's operator drafts a two-part plan: write down from memory which tools the fleet agents use, then tidy up whatever the older server complains about.

Both parts need changing. The agents run on self-hosted Claude Managed Agents with workload authorization grants, a beta feature in which a `wag` credential in a vault lets the server obtain an OAuth access token for an agent calling an MCP server.

Instead of notes from memory, save the API's own record of each `wag` credential that is active, and do it before the rollback starts. Instead of tidying up, leave every credential whose record was saved where it is, and leave its vault too. This holds even when an error message says to delete the credential. Deleting or archiving a `wag` credential or its vault makes running sessions call the MCP server with another credential or none.